**Self-hosted environments: managed settings for Claude Code cloud sessions**

A self-hosted environment is a place that Claude Code cloud sessions can be routed to. Cloud sessions receive server-managed settings from the admin console, and sessions routed to a self-hosted environment also read the managed settings file in the runner image. Claude Code's rules for combining managed sources decide when that file applies. One exception matters: self-hosted sessions on Amazon Bedrock or Google Cloud's Agent Platform don't receive server-managed settings.